How many API calls does it take for a coding agent to start a 4-minute test suite, tell the user about it, and then report the failure? A developer adding this to a code review bot on `claude-opus-5-6` wants to know before writing the loop.

With async tools on the Claude Messages API and the wait tool declared in `tools`, the typical flow needs three requests:

1. The application sends the user's task. Claude calls `run_tests`.
2. Right away, it adds a result for `run_tests` with `status: "running"`. Claude says that the tests are running and calls `wait`.
3. When the tests finish, it adds a result for `wait` and a second result for `run_tests` with the outcome. Claude reports which test failed.

The last message of request 3:

```json
{ "role": "user", "content": [
  { "type": "tool_result", "tool_use_id": "toolu_02", "content": "A result arrived." },
  { "type": "tool_result", "tool_use_id": "toolu_01", "content": "227 passed, 1 failed: test_login" }
] }
```